**From `requires_action` to `running`**

`requires_action` is the stop reason of a thread that is idle until the developer answers a call. With async tools in Claude Managed Agents (beta), the thread goes to `running` when you answer the last call that waits on you. Other input can do this sooner: an answer while other calls still wait, an accepted message, a message from inside the session, or an update that removes a waiting call's tool. The thread can go idle again with no response from the agent.